A Claude Managed Agents (beta) multiagent session has a limit of 25 child threads, and a developer counting threads against that number can leave one kind out. When the primary thread asks its advisor model for mid-turn guidance, the platform spawns a thread for the consultation without using up any of the allowance. The exempt threads are the advisor threads, which carry the reserved name `anthropic.advisor`.